**What commands does the MCP tunnels `setup` tool have, and when would I pick each one?**

Two subcommands are documented for the setup component of MCP tunnels on Claude Platform, a research preview feature.

`setup init` does the provisioning. It attaches to an existing tunnel, or creates one if you supply no tunnel ID, then produces a CA and a server certificate, registers the CA, and retrieves the tunnel token. Reach for it when bringing a tunnel up, and re-run it with a new `--token-version` value when you want the token rotated.

`setup renew-cert` is much narrower. Its only job is to reissue the server certificate, signed by the CA already stored, and it calls no API. Choose it when the server certificate needs replacing.